Each time a hotel guest moves from check-in to room service, a concierge bot on Claude Sonnet 5.6 appends a `system` message to `messages` with that department's instructions. The bot resends declined requests to Claude Sonnet 5 from its own code.

Claude Sonnet 5 is a permitted fallback model of Claude Sonnet 5.6, but it doesn't support `system` messages inside `messages`. The retry needs three precautions. First, leave those messages out of the request that goes to `claude-sonnet-5`. Second, send no credit token, the token that would redeem fallback credit from the refusal. Third, keep the `system` messages in the stored history.

In practice the developer builds a filtered copy of the conversation for the retry and leaves the saved original intact.